**`.strict()` and `.describe()` on a tool's Zod input schema**

`UserSearchInputSchema` is the Zod object schema that defines the input of the sample search tool in the Node/TypeScript guide of Anthropic's mcp-builder skill, which covers v1 of the MCP TypeScript SDK. Zod is the library the guide uses for runtime input validation. Every field in the schema has a `.describe(...)` text, and the object ends with `.strict()`, which forbids extra fields. The schema object itself is then passed as `inputSchema` when the tool is registered. One of its four fields is shown here:

```typescript
const UserSearchInputSchema = z.object({
  offset: z.number()
    .int()
    .min(0)
    .default(0)
    .describe("Number of results to skip for pagination")
}).strict();

// in the registerTool config:
// inputSchema: UserSearchInputSchema
```